**Amazon Bedrock shows four preserved thinking models and Azure-hosted Foundry shows four. Same four, right?**

Only three of them match. In the Messages API, Amazon Bedrock (not bedrock-runtime) and Microsoft Foundry (hosted on Azure) both list preserved thinking for Claude Opus 5.5, Claude Sonnet 5.5, and Claude Haiku 5.5. The fourth slot differs: Amazon Bedrock has Claude Fable 5.1, while Microsoft Foundry (hosted on Azure) has Claude Sonnet 5.6.

Preserved thinking determines which thinking blocks from earlier turns the model can use. If you want one model with that feature on both offerings, choose from the three they share.